A data analyst called Ingrid has asked around her lab for an Anthropic API key so that she can reword the description of an agent that summarizes experiments. Nobody has one to give her, although her laptop has the `gcloud` command-line tool and the lab reaches Claude through Google Cloud.

The Google Cloud (Anthropic managed) form of the Managed Agents Update Agent request uses no Anthropic API key. It authenticates with a Google application-default access token, which `gcloud` prints and curl passes as a bearer token:

```bash
-H "Authorization: Bearer $(gcloud auth application-default print-access-token)"
```

The header name, `Authorization: Bearer`, is the same one the direct Claude API call uses with `$ANTHROPIC_API_KEY`; the value is what changes. Ingrid adds this line to her request to `claude.googleapis.com`, together with the beta header `anthropic-beta: managed-agents-2026-04-01`.